**Script files as the `ssh` program on Windows in Claude Desktop**

A Windows administrator who writes a `.bat`, `.cmd`, or `.ps1` file around `ssh` will find that Claude Desktop leaves it unused for SSH remote sessions. Putting the file first on the `PATH` doesn't change that, and neither does pointing `sshClientPath`, the setting that pins the `ssh` program, at it. The only form of `ssh` wrapper that the Windows app accepts is an `.exe` file.